Preferences for a company digest become clearer with use. A reader finds out which formatting suits them and which channels turn out to be the best places to draw information from. Those discoveries are worth passing to Claude as feedback. With the format and the source channels worked out, the user can take a further step and request that Claude create a custom Skill.